A podcast platform's show-notes worker runs fine right after deployment, then starts receiving `401 authentication_error` at sign-in. A startup script copies the identity provider's token to a local path once, and nothing refreshes that copy.

An expired token is one cause of this error in Workload Identity Federation, which exchanges an identity provider's JWT for an Anthropic token. The exchange is refused when the JWT's `exp` claim lies in the past by more than the 30-second clock-skew window.

Two checks resolve it. First, confirm that the identity provider is projecting a fresh token to disk. Second, confirm that the SDK is rereading the token file. The Anthropic SDK rereads the path in `ANTHROPIC_IDENTITY_TOKEN_FILE` on every exchange so that rotated tokens stay current. The developer should point that variable at the projected file that rotates, in place of the one-time copy.